`run_id` identifies a single run of a task in the TypeScript Agent SDK and requires v0.3.292 or later. A task that runs again under the same `task_id`, such as a subagent that Claude resumes, receives a new `run_id`. One run's `task_started`, `task_progress`, `task_updated` and `task_notification` messages all carry the same value. So does the run's entry in each `SDKBackgroundTasksChangedMessage`, and so does the `runId` on the origin of the user message that delivers the run's notification. These trimmed messages come from a background subagent resumed once:

```json
{"subtype": "task_started", "task_id": "a5c2e8f41b09d7a36", "run_id": "0mubbs7i8-6f0c2d41"}
{"subtype": "task_notification", "task_id": "a5c2e8f41b09d7a36", "run_id": "0mubbs7i8-6f0c2d41", "status": "completed"}
{"subtype": "task_started", "task_id": "a5c2e8f41b09d7a36", "run_id": "0mubc18m1-b7719e05"}
```